**Q: I've heard that `ImageRun` in the `docx` library needs the image format spelled out, and that alt text needs all of its fields. True?**

Both points are right, according to the `docx-js.md` tutorial in the resume-generator demo of anthropics/claude-agent-sdk-demos. It says the `type` parameter is required and takes png, jpg, jpeg, gif, bmp or svg. Within `altText`, the three fields `title`, `description` and `name` are all required. The image bytes go in `data`, and `transformation` sets `width`, `height` and `rotation`, with rotation given in degrees.

```javascript
new Paragraph({
  alignment: AlignmentType.CENTER,
  children: [new ImageRun({
    type: "png",
    data: fs.readFileSync("image.png"),
    transformation: { width: 200, height: 150, rotation: 0 },
    altText: { title: "Logo", description: "Company logo", name: "Name" }
  })]
})
```